# Incident write-up: a Claude Enterprise MCP tunnel call that ended in a 404

On Tuesday a member reported that a new inventory connector in claude.ai failed whenever Claude used one of its tools. The connector reaches our MCP server through an MCP tunnel in Claude Enterprise, installed with Docker Compose on one host. A few log commands on an install of the tunnel stack separate a connection fault from a certificate fault or a fault at the MCP server, so we began there.

**Collecting logs.** In the deployment directory we read 15 minutes from the tunnel client, which connects to Anthropic, and from the proxy, which routes requests to our server:

```bash
docker compose logs --since 15m tunnel-client
docker compose logs --since 15m mcp-proxy
```

**Point 1: the tunnel client's connection to Anthropic.** Docker Compose installs run the `doctor` command from the troubleshooting case for a tunnel client that never connects. It passed. A pass has its own case to follow, so we followed it before continuing. On Helm we would have confirmed that each pod is Ready, a state that takes at least one connection.

**Point 2: the TLS handshake between Anthropic and the proxy.** The proxy log held no handshake failure.

**Point 3: routing to the MCP server.** Here the proxy writes either `request completed` with the server's status or a proxy error, a group that covers `421` and redirects. Ours showed `request completed` with `404`. That status can mean a wrong path in the connector URL, and the URL did contain a typo.

**If the logs had been silent.** With nothing logged for the request, the next checks would have been the organization, the certificate and the route.

These steps also hold for research preview tunnels, but only on release 3.0.0 or later.